**Zoom plugin, Contact Center web example: which SDK version and capabilities go in the config call?**

Version `"0.16.0"` and five capabilities. The "Engagement-Aware State" example in the Zoom plugin, a partner-built Claude plugin in anthropics/knowledge-work-plugins, opens with this awaited call:

```javascript
await zoomSdk.config({
  version: "0.16.0",
  capabilities: [
    "getRunningContext",
    "getEngagementContext",
    "getEngagementStatus",
    "onEngagementContextChange",
    "onEngagementStatusChange",
  ],
});
```

Three of the names start with `get`: `getRunningContext`, `getEngagementContext` and `getEngagementStatus`. The other two, `onEngagementContextChange` and `onEngagementStatusChange`, are events for which the example later registers listeners. The configuration comes before any of the state handling in the example.